**Q: `egress-check.sh` exited 2. Did my egress rule fail?**

No. Status 2 means a setup problem, such as an unset value or a missing program, and the script stopped before it tested the rule. This script checks the egress rule on self-hosted Claude Code runners that use the self-hosted Agent Proxy (public beta). It prints one `PASS` or `FAIL` line per check and has three exit statuses:

- 0 when every check passes
- 1 when any check fails
- 2 for a setup problem

The rule passes when each line starts with `PASS` and the script exits 0. In a control run outside the rule, `FAIL` on lines that end in `connects` or `answers` is expected.